Everyone on a game studio's engine team gets a formatting plugin in Claude Code because the project's settings switch it on. Marcus finds that it interferes with a generated-code experiment he is running. He wants it off on his machine, and his teammates should keep it.

Claude Code handles this with a scope override. A scope names the settings file a plugin command writes to: `user`, `project`, or `local`. When you give `claude plugin enable` or `claude plugin disable` a `--scope` where the plugin isn't declared, and that scope takes precedence over the one that declares it, Claude Code writes an override at the scope you passed. Marcus runs:

```bash
claude plugin disable formatter --scope local
```

The project-enabled plugin is now off for him alone. The override is written only for a scope that takes precedence; with any other undeclared scope the command fails.